`AsyncAnthropic` replaces `Anthropic` when the Anthropic Python SDK is used from async code. Its `messages.create` takes the same arguments as the synchronous version, but the call is awaited inside an `async def` function, which `asyncio.run(main())` starts.

```python
import asyncio
from anthropic import AsyncAnthropic

client = AsyncAnthropic()


async def main() -> None:
    message = await client.messages.create(
        max_tokens=1024,
        messages=[{"role": "user", "content": "Hello, Claude"}],
        model="claude-opus-5-6",
    )
    print(message.content)


asyncio.run(main())
```